**Does creative-review in the Whatagraph Marketing plugin really look at the ad images, or is it just crunching performance metrics?**

It looks at the images. creative-review, part of the Whatagraph Marketing plugin for Claude, reviews ad creatives by viewing the actual images next to their results, on Meta, Google, TikTok, LinkedIn and other channels. From that pairing of picture and performance, it covers winners, losers, what the best creatives have in common, and fatigue. So a question like what your strongest Meta ads share is answered from the creatives themselves together with their results.